No list of unfinished tool calls comes back from the Claude Messages API, and no timeout is measured for a call that has been open for a long time. Everything that the API knows about a call's state comes from the conversation that the application sends. Tracking which slow calls still lack an outcome is the application's job. These conditions apply to async tools, the feature where a slow call gets a `status: "running"` result first and its outcome later.